A QA engineer, Ben, inherited a test-writing helper that a former teammate defined for Claude. The helper disregards the naming conventions that the project's instructions file spells out, although the main conversation respects them.

The helper is a custom subagent in Claude Code. A custom subagent loads `CLAUDE.md`, the project instructions file, the same way the main conversation does, with one exception: a definition that sets `omitClaudeMd`. Ben should open the agent's file and look for that field. If it is there, he removes it.

If the field is absent, he puts the critical instructions, here the naming conventions, in the body of the agent file. That body becomes the agent's system prompt. The built-in Explore and Plan agents are a separate case: they skip `CLAUDE.md` at startup, so instructions must be restated in the delegating prompt.